Tomás produces podcasts and has hired a developer to build a Linux program that works with the sound from his Zoom interviews. The developer asks which audio packages belong on the server.

The partner-built Zoom plugin in anthropics/knowledge-work-plugins uses PulseAudio for audio support in its Linux reference for the Zoom Meeting SDK. On Ubuntu 22/23, the reference installs seven packages, including several ALSA ones:

```bash
apt-get install -y \
    libasound2 \
    libasound2-plugins \
    alsa \
    alsa-utils \
    alsa-oss \
    pulseaudio \
    pulseaudio-utils
```

On CentOS 8/9, the list is shorter:

```bash
sudo yum install -y pulseaudio pulseaudio-utils
```

Both systems get `pulseaudio` and `pulseaudio-utils`. The `libasound2` and `alsa` packages appear only in the Ubuntu list, so the developer picks the command that matches Tomás's server.